Scoping is the second diagnostic step for a Ping Identity SSO/SCIM email mismatch in a Claude Enterprise or Console organization. If most or all provisioned people share the same email format mismatch, the problem is systemic and is fixed in the identity provider's SCIM attribute mapping. If only one or two people are affected, inspect their profiles. In PingOne, compare Username and Email under Identities → Users → [User]. In PingFederate with LDAP, compare `mail`, `userPrincipalName`, `sAMAccountName` and any other attributes used in the adapter mapping.